**Q: We're picking where to run a Claude document pipeline. Which platforms give us PDFs in both plain API calls and agents, without a caveat on how the file is supplied?**

Three platforms fit that description: the Claude API, Claude Platform on AWS, and Claude Models on Google Cloud (Anthropic managed). On each one, PDF support is available for all models through the Messages API and through Managed Agents. None of them lists a restriction on source type, meaning the way the PDF is provided, such as base64 data or a Files API `file_id`.

Read the names carefully, because similar-sounding offerings differ. Amazon Bedrock and Claude Models on Google Cloud (Google managed) both limit PDFs to base64 sources.